**I assumed the combined meeting audio from the Zoom Meeting SDK comes in as stereo. Is that right?**

No, it is mono. In the Zoom Meeting SDK, the `onMixedAudioRawDataReceived(AudioRawData *data)` callback delivers the mixed audio of all participants as 16-bit PCM, mono, at either 16kHz or 32kHz. The meeting-bots guide in the partner-built Zoom plugin for Claude forwards three values to a transcription service: the buffer, its length and the sample rate.

```cpp
void onMixedAudioRawDataReceived(AudioRawData *data) override {
    transcriptionService.process(
        data->GetBuffer(),
        data->GetBufferLen(),
        data->GetSampleRate()
    );
}
```

Here `transcriptionService` stands for whatever transcription service your bot uses.